A trial with several primary endpoints, or several analyses of one endpoint, has two options: state the statistical adjustment applied to its Type I error criteria, or explain why no adjustment was considered necessary. Each primary endpoint also needs a described approach to outliers, nonadherence, participants lost to follow-up and missing data, including a justification for any imputation technique chosen. Section 9.4.2 of the protocol template in Anthropic's clinical-trial-protocol skill, hosted in anthropics/healthcare, contains these instructions.